A playground, as the `playground` skill in Anthropic's claude-plugins-official repository defines it, is a self-contained HTML file with three areas. Interactive controls sit on one side, a live preview sits on the other, and a prompt output with a copy button runs along the bottom. The user adjusts the controls and explores visually. When finished, the user copies the generated prompt and brings it back into Claude.